Before a Thursday council meeting, a policy aide named Devon needs a few grounded points on how AI use differs across kinds of work. He has never written a line of analysis code, and he has no time to download a dataset and learn its layout.

Neither step is required with the Anthropic Economic Index connector. The Anthropic Economic Index measures how AI is actually being used in the economy, and the connector gets a person to that data in plain language, without downloading a dataset or writing analysis code. The questions go to Claude in a chat.

Devon finds the connector in claude.ai and writes his question the way he would say it to a colleague, for example, which occupations use AI the most.